# How to connect Telegram to a Claude Code session

The Telegram channel is a Claude Code plugin whose MCP server pushes messages sent to your bot into your open session. Channels are a research preview that needs Bun, claude.ai or Console API key authentication, and feature-flag fetching on. Amazon Bedrock, Google Cloud's Agent Platform and Microsoft Foundry don't support them, and Team or Enterprise organizations must enable them first.

1. **Create the bot.** Open BotFather in Telegram and send `/newbot`. Supply a display name and a unique username that ends in `bot`, then copy the token BotFather gives you.

2. **Install the plugin.** Run `claude` and paste:

   ```
   /plugin install telegram@claude-plugins-official
   ```

   Choose **Install for you (user scope)** to get the plugin in all your projects. Wait for `Plugin is now active.`

3. **Store the token.**

   ```
   /telegram:configure <token>
   ```

   The token goes into `~/.claude/channels/telegram/.env`. Setting `TELEGRAM_BOT_TOKEN` in your shell before launching Claude Code also works.

4. **Restart with the channel flag.** Exit Claude Code, then run:

   ```bash
   claude --channels plugin:telegram@claude-plugins-official
   ```

   At the prompt, start the plugin's MCP server with your token:

   ```
   /mcp reconnect plugin:telegram:telegram
   ```

   `Reconnected to plugin:telegram:telegram` means that it started.

5. **Pair your account.** Send the bot any message in Telegram, and it answers with a pairing code. If nothing comes back, confirm that the session was started with `--channels`. In Claude Code, run:

   ```
   /telegram:access pair <code>
   ```

6. **Restrict direct messages** to your account alone:

   ```
   /telegram:access policy allowlist
   ```